**What a `/btw` side question can see in Claude Code**

A `/btw` side question in Claude Code has a view of what the conversation already holds: your messages, Claude's replies, and the tool results Claude has gathered. You can therefore ask about code Claude has already read, a decision it made earlier, or anything else from the session. The side question has no tool access, so its answer comes only from material that is already in context.